Prompt subsections are the recommended way to build a complex prompt for a Claude customer support agent. The developer writes one part at a time, working task by task; Anthropic's car insurance example begins with the "Greeting and general guidance" task. The finished prompt has to give Claude enough direction and context to respond appropriately while leaving enough flexibility for a wide range of customer inquiries. Separate parts also simplify debugging, since an individual piece can be adjusted quickly.